**Q: We never set `top_p`, and I'm trying to reproduce a Claude API experiment from April 2025. Did the default move? Also, can I touch `top_p` with extended thinking on?**

The default did move. On May 22, 2025, Anthropic changed the Messages API default for `top_p`, the nucleus sampling parameter, from 0.999 to 0.99 for all models. The stated goals were higher answer quality and fewer tool errors. Your April runs used 0.999, and the way to revert the change was to set that value explicitly:

```json
"top_p": 0.999
```

The same May 22 release covered your second question. With extended thinking enabled, `top_p` could be set to values between 0.95 and 1, a range that includes both 0.99 and 0.999.